# Comparison sheet: one Claude Console switch, three different failures

**Allow images and PDFs by URL** decides whether an organization's requests may point Claude at an image or PDF hosted online, which is what a `url` source does. The switch sits on the **Capabilities** page of the Claude Console (https://platform.claude.com/settings/capabilities). It starts out on, and an organization admin can turn it off. A change can take as long as an hour to apply.

The switch exists on three platforms only: the Claude API, Claude Platform on AWS, and Claude Models on Google Cloud (Anthropic managed).

Once it is off, the effect of a `url` source depends on where the file is used.

| Where the file is sent | What happens |
| --- | --- |
| Messages API request | The request fails with the error code `organization_media_urls_disabled`. |
| Message batch | Every request that has a URL-sourced image or PDF gets an `errored` result. |
| Claude Managed Agents session | The agent keeps going without the file. |

The third row differs from the other two because the work continues. The agent loses every image or PDF with a `url` source, and that includes files that arrived in the session while the switch was still on. Turning the switch back on returns none of them. The developer has to send each dropped file again in a new message.

Two other source types are untouched in all three cases. A base64 source embeds the encoded file in the request body, and a `file_id` source references a file uploaded earlier through the Files API. Both keep working with the switch off, so either one still gets the image or PDF to Claude.